Most questions to a ski resort's guest assistant are easy, such as lift hours, but now and then a family asks for a five-day plan across lessons, rentals and terrain. The developer raises the request-wide effort level for those and notices that the earlier conversation sometimes stops being read from the cache.

Changing top-level effort between Claude API requests can miss the prompt cache for messages, and that holds on every model. Two alternatives avoid the loss. Per-message effort, appended to the conversation, keeps the cache for tools, system prompt and messages. Guidance added to the latest user message, such as a line asking Claude to consider the plan carefully, keeps all three as well.

The resort's assistant can therefore leave top-level effort fixed for the whole chat and use either method when the hard question arrives.